In a pull request for a podcast show-notes generator, a junior PHP developer logs `$message->stopDetails->explanation` after every Claude API call. The reviewer asks under which circumstances that line is safe to run.

The Anthropic PHP SDK pattern puts two tests in front of it. The first confirms that Claude declined the request, meaning `stopReason` equals `'refusal'`, which is the case where the response carries the structured `stopDetails` object. The second confirms that `stopDetails` is not null. Only when both hold does the code read the two properties that describe the refusal:

```php
if ($message->stopReason === 'refusal' && $message->stopDetails !== null) {
    echo $message->stopDetails->category;
    echo $message->stopDetails->explanation;
}
```

With the unconditional log line moved inside this block, ordinary completed episodes skip it and declined ones record their category and explanation.